Which refusal signal should code watch when Claude is reached through Amazon Bedrock, its bedrock-runtime variant, Microsoft Foundry, or Google Cloud (Anthropic managed or Google managed)? It should watch for a stream that ends with `stop_reason` `"refusal"`, with `stop_details` on the `message_delta` event. The `session.status_idle` signal belongs to Managed Agents, which isn't listed for streaming refusals on those five platforms. There, a response that a safety classifier stops is supported through a single listed API, the Messages API, which is Available for all models.